In a chess coaching app, Claude reasons through each position before commenting, and a lesson can span many exchanges. The developer sees reasoning about long-finished positions riding along in the history and wants only the recent analysis to take up context.

Thinking block clearing is the tool for managing context and prompt caching in conversations that carry thinking blocks from earlier turns. It belongs to context editing on the Claude API, a beta feature, and its strategy name is `clear_thinking_20251015`. The developer adds it as an edit and uses `keep` to say how many recent assistant turns hold on to their thinking. This Python SDK request keeps two:

```python
response = client.beta.messages.create(
    model="claude-opus-5-6",
    max_tokens=16000,
    messages=messages,
    betas=["context-management-2025-06-27"],
    context_management={
        "edits": [
            {
                "type": "clear_thinking_20251015",
                "keep": {"type": "thinking_turns", "value": 2},
            }
        ]
    },
)
```

Clearing invalidates the prompt cache at the point where it occurs.